Contacting your Anthropic account team is one way to get permission to encrypt Claude Platform data under your own key, and applying for Enterprise Data Controls is another option. Neither one involves Enterprise Frontier Safeguards (EFS), the beta offering whose setup on Claude Platform grants the same access to organizations that use it. Whichever route you take, the feature you gain access to is the customer-managed key (CMEK), so EFS is one route to it rather than a requirement.